# Quiz: refusal fallback in the Python, TypeScript and Java SDKs for Claude

The subject is the beta client-side middleware that retries refused Claude messages on the models in a fallback list. Answers follow each question.

**1. Which of these three SDKs calls the component an interceptor?**
Java, with `BetaRefusalFallbackInterceptor`. Its state comes from `BetaFallbackState.create()` and travels through `RequestOptions.builder().fallbackState(state)`.

**2. Which one passes the state with a block instead of a request option?**
Python. The middleware is `BetaRefusalFallbackMiddleware`, the state is `BetaFallbackState()`, and calls go inside `with state:`.

**3. How does TypeScript receive its state?**
A `new BetaFallbackState()` goes in the `fallbackState` request option, for use by `betaRefusalFallbackMiddleware()`.

**4. A non-streaming retry returns an error while more entries remain. What happens?**
Python, TypeScript and Java all raise that error.

**5. A streamed refusal gets through to TypeScript code. What reports it?**
The `onError` option, which only TypeScript has. Unless you replace it, it logs the error. Its `kind` is one of `no_credit_token`, `chain_exhausted` and `request_failed`.

**6. You want no fallback at all in one environment. Which list do you empty?**
The fallback list, since an empty one turns the middleware off.

**7. What if you empty `betas` instead?**
The middleware stays on but adds no betas to requests, so refusals arrive without a credit token. The `betas` option exists in these three SDKs and also in C# and Ruby.